Consider an agent built on the Claude API whose tools should run only under certain conditions, or only after a person says yes, or with logging of the team's own design. Conditional execution, human-in-the-loop approval, and custom logging all point to the same approach: write the manual tool-use loop. The alternative, the beta tool runner in Anthropic's SDKs, runs tools automatically when Claude calls them, and these three needs are the cases where the manual loop replaces it.